Before writing any integration code, a platform administrator wants to confirm from a terminal that his compliance key can fetch a session record. He has the key and a session ID, but is unsure which headers the request needs.

The Claude Compliance API's endpoint for retrieving a local session takes an `anthropic-version` header and an optional `x-api-key` header. The documented request omits `x-api-key` and authenticates with a Bearer token in the `Authorization` header:

```bash
curl https://api.anthropic.com/v1/compliance/apps/sessions/local/$LOCAL_SESSION_ID \
    -H 'anthropic-version: 2026-10-21' \
    -H "Authorization: Bearer $ANTHROPIC_COMPLIANCE_API_KEY"
```

He exports his key as `ANTHROPIC_COMPLIANCE_API_KEY` and the session's `clls_` identifier as `LOCAL_SESSION_ID`, then runs the command. A 200 response contains one session object whose `type` is `"compliance_local_session"`. A session whose inference calls have all aged out under retention returns 404.